**Do long responses on the Claude API resume by default now, or is there something to opt into? I expected it to be automatic.**

You have to opt in. Resumable Messages, which let one assistant turn pause and continue in a later request with a resumption token, are in beta, and the request has to carry this header:

```
anthropic-beta: resumption-2026-10-08
```

No second beta value is listed as required for the feature. A request that enables it also includes `resumption` of type `enabled`. On the Claude API, Claude Opus 4.8 and Claude 5 and later models support the beta. Earlier models accept the request but can pause only directly after a server tool call or result, and a cloud platform might support fewer models.